A small team runs a genealogy app that uses the Claude API to transcribe and explain old family letters. They keep token counts in one log and invoice totals in another, and the two never seem to describe the same weeks.

The Usage and Cost Analytics API supplies both halves. One endpoint reports token counts, and the other reports cost amounts in cents:

```
GET /v1/organizations/analytics/usage
GET /v1/organizations/analytics/cost
```

The team reads both over the same date range, since a token profile for March can't be lined up against a dollar profile for mid-March to mid-April. With matching ranges, `/usage` shows where tokens went and `/cost` shows what was charged. Access requires an organization credential, whose type depends on the organization type and platform. Individual accounts have none.